**Q: Claude Code, managed settings. Which keys do I need for blocking commands, forcing the sandbox, setting env vars, and locking down login?**

Each of those concerns has its own managed setting:

| Goal | Key |
| :- | :- |
| Block specific tools, commands, or file paths | `permissions.deny` |
| Enforce sandbox isolation | `sandbox.enabled` |
| Environment variables and API provider routing | `env` |
| Login method and organization restrictions | `forceLoginMethod`, `forceLoginOrgUUID` |

All four belong in managed settings and not in a managed CLAUDE.md, your organization's file of instructions for Claude. The Claude Code client enforces settings rules no matter what Claude decides to do, whereas CLAUDE.md text influences Claude's behavior without being a hard enforcement layer.